Account managers at a legal-research vendor work from an internal list of which law firms currently pay for their own Claude usage. The list changes only when a firm's request fails, so quiet accounts go stale.

A scheduled check fits here. Linked billing customers in Claude Platform OAuth (a beta that might not be suitable for production use) can unlink whenever they like, with no notice from Anthropic. A recurring job that checks every customer keeps your product's view of who's linked up to date, whether or not the firm sent a request recently. The job calls `GET /v1/user_profiles/{id}` for each customer's user profile, using your app's operator service account.

The interval is the vendor's decision. Running the job hourly reveals an unlink sooner than running it daily, and it costs more requests.